Sweeping extended thinking and effort on tau2-bench cannot be done with command-line flags alone, since the only option tau2's CLI exposes for the agent model is `--agent-llm`. The settings have to be injected in code, at the point where the agent makes its completion call. That call is found inside `_generate_next_message`. The eval-audit-and-sweep skill from Anthropic's Picking the Right Model workshop therefore has Claude edit the module that contains it, `src/tau2/agent/llm_agent.py`.